`include_inherited` is an optional boolean on the `anthropic_beta_claude_tag_slack_channel` data source in the Anthropic Terraform provider (public beta). When it is `true`, `settings` holds what applies in the Claude Tag Slack channel once the settings levels above the channel are taken into account, and every member of `sources` names the level a value comes from. When it is `false` or left out, `settings` holds only what the channel itself stores.

```hcl
data "anthropic_beta_claude_tag_slack_channel" "effective" {
  id                = var.channel_id
  include_inherited = true
}
```